**`Raster`: one element for a grid of cells**

`Raster` is the element that a Claude Code mod uses to draw a grid of colored cells in the terminal. It suits a heat map, a sparkline, or a game board, and one `Raster` replaces a separate `Box` for every cell. The element exists only in the terminal. A `ui.render` hook, the function that returns what the mod draws, should therefore test `e.surface` and return `Text` in any other app:

```javascript
const { Text } = $.ui.resolve(e)
if (e.surface !== 'terminal') {
  return Text({ children: ['The heat map needs the terminal.'] })
}
```